Order matters when Claude needs tools from a remote Model Context Protocol (MCP) server that requires OAuth. The OAuth flow comes first and yields an access token; the Messages API call comes second; the application refreshes the token whenever that is needed. The MCP connector (beta) accepts the token in the server's entry in `mcp_servers`, under `authorization_token`:

```json
"mcp_servers": [
  {
    "type": "url",
    "url": "https://mcp.example1.com/sse",
    "name": "mcp-server-1",
    "authorization_token": "TOKEN1"
  }
]
```